Housekeeping requests at a hotel go through a Claude agent that creates work orders, and three engineers have each added their own "should we stop now?" condition in a different place. They want one sequence.

For the TypeScript SDK's beta streaming tool runner, the sequence has four steps, applied to each turn's final message. A `refusal` exits quietly first. Next, `end_turn` combined with a `tool_use` block also exits. Third, a tool call paired with any stop reason other than `tool_use` or `pause_turn` throws. Last, `schema_enforcement_failed` throws. A turn that clears all four carries on as usual.

```typescript
class TruncatedToolInput extends Error {}

// inside: for await (const messageStream of runner)
const message = await messageStream.finalMessage();
const hasToolUse = message.content.some((b) => b.type === "tool_use");
if (message.stop_reason === "refusal") break;
if (hasToolUse && message.stop_reason === "end_turn") break;
if (hasToolUse && message.stop_reason !== "tool_use" && message.stop_reason !== "pause_turn") {
  throw new TruncatedToolInput(`tool input cut off by ${message.stop_reason}`);
}
if ((message.stop_reason as string) === "schema_enforcement_failed") {
  throw new TruncatedToolInput("output never matched the schema");
}
```